An owner about to connect a tool through Zapier should hear an honest setup time before anything begins: "About twenty minutes on your side," Claude says in the sample HVAC conversation. Earlier in that exchange, Claude refers to "your field-service tool" by what it does and leaves the owner to say which platform it is. Both behaviors are pass criteria for Branch C of the happy-path example file belonging to `smb-onboard`, a skill in Anthropic's Small Business plugin.